**Who can add and remove people in Claude?**

*We have a new hire starting Monday, and I also sent an invite request for the wrong person last week, oops. I'm just a regular User on our Claude Team plan. Can I sort this out myself, or do I have to bother the person at the very top?*

You can't do it yourself, but you don't need the Primary Owner specifically. On Claude Team and Enterprise plans, three roles can invite new members, remove members and cancel invitations: Admin, Owner and Primary Owner. The User role has none of those permissions. Any Admin in your organization can invite the new hire as a regular member and cancel the invitation that went to the wrong person.